**Q: We're on Claude Enterprise and a lot of our staff take Claude Academy courses. Is there any way to pull who's enrolled programmatically?**

Yes, if your organization is eligible. Anthropic's Claude changelog announced that the Admin API now returns Claude Academy enrollments. An eligible Claude Enterprise organization can use it to read which courses its current members are enrolled in, the status of each enrollment, and the completion dates. Two limits apply. The records cover current members, and they include only courses that count toward the organization, so the API is not a full list of every Claude Academy course a person has taken.